"We need a decision on X by Friday" qualifies as an ask because it is specific and actionable, while "We need help" does not qualify. A similar standard governs the Green/Yellow/Red color reported for a project: it should match the real situation rather than hopes for it, and marking work Yellow (at risk) counts as communicating risk well, not as failing. Both tips are found in the stakeholder-update skill of Anthropic's product-management plugin.